**Configure Third-Party Inference… in Claude Desktop**

**Developer → Configure Third-Party Inference…** opens the in-app configuration window for Claude Desktop on third-party (3P), the app running in third-party inference mode. During single-machine setup, launch the app and do not sign in or create an Anthropic account. Choose **Help → Troubleshooting → Enable Developer Mode** first, then the **Developer** menu item. On macOS these menus are in the menu bar. On Windows and Linux (beta), they are in the application menu ☰ at the top-left of the login screen.